A script that needs to know an organization's rate limits on Claude Models on Google Cloud (Anthropic managed) can fetch them programmatically, and a person can look them up at `platform.claude.com/spending/rate-limits` after opening the Claude Console. In both cases the limits shown are ones that Anthropic manages. For the script, the interface to use is the Rate Limits API, which reads limits.